# Four scvi-tools Models and Their Typical Problems Compared

Anthropic's GitHub repository anthropics/knowledge-work-plugins holds the Bio-Research plugin, whose scvi-tools skill keeps a troubleshooting reference in `bio-research/skills/scvi-tools/references/troubleshooting.md`. Besides training and batch integration issues, it has model-specific entries for scANVI, totalVI, PeakVI, MultiVI and DestVI. The last four compare as follows.

| Model | Symptom | What the guide recommends |
|---|---|---|
| totalVI | Noisy protein signal | Use denoised protein values and check isotype controls |
| PeakVI | Poor clustering | Keep more variable peaks and binarize the data |
| MultiVI | Different cell counts between modalities | Keep the same cells in the same order |
| DestVI | Poor deconvolution | Check gene overlap and the reference |

For totalVI, the denoised protein values are the second output of `model.get_normalized_expression(return_mean=True)`. Isotype controls, found by searching `adata.uns["protein_names"]` for names containing "isotype", should have low mean expression in `adata.obsm['protein_expression']`.

The PeakVI fix changes the input matrix. Peaks are selected with scikit-learn's `VarianceThreshold(threshold=0.05)`, and `adata.X = (adata.X > 0).astype(np.float32)` turns every positive value into 1.

MultiVI and DestVI both involve an intersection between two AnnData objects, along different axes. MultiVI's fix intersects cell names across the RNA and ATAC objects and subsets both to the result. DestVI's check intersects gene names across the reference and the spatial data, and the count should exceed 1000.

```python
common_cells = adata_rna.obs_names.intersection(adata_atac.obs_names)
common_genes = adata_ref.var_names.intersection(adata_spatial.var_names)
```

A DestVI reference should also be tissue-matched and contain all cell types expected in the spatial data. The guide checks its quality with `adata_ref.obs['cell_type'].value_counts()`.